# Worked example: planning a payments landscape

Suppose an analyst asks Claude for a competitive landscape of payments companies, and the competitive-analysis skill from Anthropic's anthropics/financial-services repository applies. The analyst names no grouping and no visualization. Once the outline is approved, as the skill requires before slides are created, the deck reflects these choices.

**Metrics.** The skill's row for payments lists GPV (gross payment volume), take rate, attach rate and transaction margin. A request about marketplaces would have used GMV (gross merchandise value), take rate, buyer/seller ratio and repeat rate. A SaaS request would have used ARR, NRR, CAC payback, LTV/CAC and Rule of 40, where ARR is annual recurring revenue, NRR net revenue retention, CAC customer acquisition cost and LTV lifetime value.

**Market context.** Step 1 asks for sourced size, growth, drivers and headwinds. A draft line reading "The market is large and growing rapidly" is the skill's example of a wrong answer. Its model line quantifies and cites: "Embedded payments is $80-100B in 2024, growing 20-25% CAGR (McKinsey 2024)", where CAGR is compound annual growth rate.

**Grouping.** Since the analyst left this open, Step 4 recommends the `ask_user_question` tool. The options are business model (platform, vertical, horizontal), segment (enterprise, SMB, consumer), posture (direct, adjacent, emerging) and origin (incumbent, disruptor, new entrant).

**Positioning.** Step 5 ties the visual to the situation. If two factors dominate competition, the deck gets a 2×2 matrix, with axis pairs by industry available in `references/frameworks.md`. Comparing many factors points to a radar/spider chart, and natural strategic clusters point to a tier diagram. A value chain map suits vertical industries, while an ecosystem map suits platform markets.